**Two surprises to avoid when reconfiguring a tunnel**

Everyday edits to a Helm-deployed MCP tunnel, such as a NetworkPolicy change, a different replica count or a new route, can go wrong in two ways: a newer chart arrives unplanned, or a route you deleted silently survives Helm's deep merge. Pinning the chart with `--version` prevents the first. Supplying a full `values.yaml` in place of `--reuse-values` prevents the second. MCP tunnels are a Claude Platform research preview.

```bash
helm upgrade mcp-tunnel \
  oci://us-docker.pkg.dev/anthropic-public-registry/charts/mcp-tunnel \
  --version 2.1.0 \
  -n mcp-tunnel \
  -f values.yaml
```